# Worked example: an AI transcription bot on Zoom RTMS

A developer wants live transcripts from a Zoom meeting. The event-subscription guide in the partner-built Zoom plugin for Claude (anthropics/knowledge-work-plugins) recommends RTMS, its real-time media pattern, for AI transcription and recording bots. It rates RTMS as very low in latency, meeting-specific in scope and high in setup complexity.

**Why RTMS.** Both RTMS and the Meeting SDK are tied to one meeting, but they supply different things. The SDK emits in-meeting events (onUserJoin, onActiveSpeaker, onUserUpdate, onReceiveChatMsg). RTMS supplies participant events together with audio/video streams and transcripts, which is the material this bot processes.

**Authorization.** The REST API accepts either `meeting:read:admin` or `meeting:read`. RTMS is stricter according to the guide: it requires `meeting:read:admin` and an RTMS-enabled account.

**The build order.** The skill chain is `zoom-rest-api` → `rtms`, in three steps.

1. Get the meeting with `GET /meetings/{meetingId}`.
2. Wait for the webhook. The setup phase subscribes to `meeting.rtms_started`, whose payload carries the session details:

```javascript
app.post('/webhooks/zoom', (req, res) => {
  const { event, payload } = req.body;
  
  if (event === 'meeting.rtms_started') {
    const { rtmsSessionID, meetingUUID } = payload.object;
    
    // Step 3: Connect to RTMS
    connectToRTMS(rtmsSessionID, meetingUUID);
  }
  
  res.status(200).send();
});
```

3. Connect to RTMS. In the guide's example, `connectToRTMS` opens a WebSocket (`ws`) to `wss://rtms.zoom.us/ws` and, once it is open, subscribes to media types:

```javascript
ws.send(JSON.stringify({
  type: 'subscribe',
  mediaTypes: ['audio', 'transcript', 'chat']
}));
```